Every `Anthropic::Client` instance in the Anthropic Ruby SDK owns a separate HTTP connection pool, and that pool has a default size of 99. Because the pool belongs to the instance, building another client creates another pool. The recommendation in most settings is therefore to create the client once for each application.

```ruby
# Create once for the application
anthropic = Anthropic::Client.new
```